**Data-handling settings and stored sign-offs**

A team writing firmware tools for 3D printers uses zero data retention (ZDR) for Claude Code. One developer assumes that a security sign-off and note typed into claude.ai will not be kept either.

That assumption is wrong. The sign-off is an attestation on the Security posture page in claude.ai, made up of fields (such as the control, value, and dates) and a comment (the written answer). Under ZDR for Claude Code, Anthropic stores both the fields and the comment.

Anthropic also stores attestations under customer-managed encryption keys (CMEK) and on a HIPAA-ready Enterprise plan. None of the three settings shortens how long the fields or a saved comment are stored. They stay until someone clears the attestation or Anthropic deletes them along with the organization, so the developer writes the note expecting it to be kept.